**How to cluster entity names with structured outputs in the Anthropic Python SDK**

This procedure, from the Claude Cookbook knowledge graph guide of March 23, 2026, merges different names for one entity. It uses structured outputs: you pass a Pydantic model to `client.messages.parse()` and get back a typed object that validates against it.

First, define the output shape and the prompt. A cluster has one canonical name and a list of aliases.

```python
import anthropic
from pydantic import BaseModel

client = anthropic.Anthropic()
SYNTHESIS_MODEL = "claude-sonnet-5-5"

class Cluster(BaseModel):
    canonical: str
    aliases: list[str]

class ResolvedClusters(BaseModel):
    clusters: list[Cluster]

RESOLVE_PROMPT = """Below are {entity_type} entities extracted from several documents. Some are different surface forms of the same real-world entity.
<entities>
{entity_list}
</entities>
Cluster them. Each input name must appear in exactly one cluster's aliases list. Entities that are genuinely distinct get their own single-element cluster. Use the descriptions to avoid merging entities that merely share a name. The canonical name should be the most complete, unambiguous form."""
```

Next, write the call for one entity type. Each unique name becomes a `- name: description` line.

```python
def resolve(entity_type: str, entities: list[dict]) -> list[Cluster]:
    unique = {}
    for e in entities:
        unique.setdefault(e["name"], e["description"])
    entity_list = "\n".join(f"- {name}: {desc}" for name, desc in unique.items())
    response = client.messages.parse(
        model=SYNTHESIS_MODEL,
        max_tokens=4096,
        messages=[{"role": "user", "content": RESOLVE_PROMPT.format(
            entity_type=entity_type, entity_list=entity_list)}],
        output_format=ResolvedClusters,
    )
    return response.parsed_output.clusters
```

Then call `resolve` once per type inside a `try` block that catches `anthropic.APIError`. When a call fails, give every name of that type its own cluster with `Cluster(canonical=n, aliases=[n])`, so that the names still reach the graph unmerged.

Finally, record the clusters in two dictionaries. `alias_to_canonical` maps each alias to its canonical name, and `canonical_info` holds the type and the aliases for each canonical name.